A research software engineer, Anjali, audits how Claude splits up a literature-processing job in her Python agent. Some delegated pieces are trivial and others are hard, and she wants to see which model and how much reasoning each one was assigned.

The input of Claude Code's built-in `Agent` tool, which launches a new agent for a task, carries both choices as nullable fields:

```python
{
    "model": "sonnet" | "opus" | "haiku" | "fable" | None,
    "effort": "low" | "medium" | "high" | "xhigh" | "max" | None,
}
```

`model` is a model override for the new agent, and `effort` is its reasoning effort. In the Python Agent SDK she can log both from the call's input. The requested `model` can differ from the one used when `availableModels` or another override applies. On Claude Code v2.1.174 or later, `resolvedModel` in the `"completed"` output names the model the subagent started on.